A life scientist with only a few free minutes can still finish a whole lesson, since none runs longer than 7 minutes and the shortest take 2. For the majority of lessons the learner works directly in Claude on a practical exercise. That format belongs to Claude Academy's AI Fluency for Scientists course, which is in beta.